# Decision guide: keep your personal Claude account or move it to your organization?

You have a personal Claude account (one you signed up for yourself) and an organization account from a Team or Enterprise plan, both on the same email address. These questions help you choose between keeping both and migrating.

**Has an admin claimed your account?** If not, you can postpone the choice. **Keep both accounts** leaves the personal account active and unchanged, and you switch accounts by clicking your initials or name in the lower left corner. The option to move remains in Settings > Account.

**Are you comfortable with your organization accessing your old conversations?** Everything that moves becomes accessible to the organization in the same way as the rest of its data. Its Primary Owner can export it, for example, and any data retention policy the organization has set covers it too. If that doesn't suit some of your chats, keeping both accounts avoids it, because you can't choose which chats move.

**Do you use Personal Finance?** Team and Enterprise plans don't offer it, and it doesn't move. Keep the personal account if you want to go on using it. If you migrate anyway, unlink your banks before you start.

**Have you saved what would be left behind?** The personal account closes when the move finishes, or a few weeks later if you subscribed through the Apple App Store. Once it's closed, you can't open it or export from it. What remains inside is deleted with the account per Anthropic's data retention practices, including Claude Docs, other artifacts that didn't move, custom skills, and Cowork tasks in the cloud. The move can't be reversed, so wait until you have your copies.